A law firm or in-house legal team that needs a first version of an internal AI usage policy can get one drafted from published model policies and fitted to its own practice profile. The result is meant for attorney review and adoption, so it is a starting draft and not a completed policy. The research-and-synthesis tool that does this work is policy-starter, a skill that Anthropic ships in the ai-governance-legal plugin of its claude-for-legal GitHub repository.